Projects and skills give Claude different kinds of help. Projects provide static background knowledge, which is always loaded when a user starts a chat within the project. Skills, which are folders of instructions, scripts, and resources, provide specialized procedures. They activate dynamically when needed and work everywhere across Claude rather than inside one project.